**How to look up what email-agent 1.0.0 shipped**

The email-agent demo in anthropics/claude-agent-sdk-demos records every notable change in its changelog. These steps show how to use that record to check the non-feature contents of version 1.0.0.

1. **Know the conventions.** The changelog's format is based on Keep a Changelog 1.0.0, and the project adheres to Semantic Versioning 2.0.0 for its version numbers. The "1.0.0" in Keep a Changelog 1.0.0 is the version of that format, separate from the demo's own version 1.0.0.

2. **Find the dated entry.** The release appears as `[1.0.0] - 2025-08-01`. An `[Unreleased]` entry sits above it and lists a chore, the initial project setup and configuration.

3. **Check Documentation.** On 2025-08-01 the project shipped a README containing setup and usage instructions, examples of environment configuration, and API documentation for `EmailSearcher`, the class in the demo's TypeScript implementation.

4. **Check Tests.** The release included unit tests of `EmailSearcher` functionality, reporting of test coverage, and a setup for continuous integration (automatic checks on code changes). The suite used the Jest testing framework.

5. **Check Build System.** Three items were recorded for 1.0.0: configuration for TypeScript, setup of the Jest framework, and configuration of the npm package.

As an example, a person asking whether version 1.0.0 reported test coverage would go to step 4 and find that it did. A person asking which package tooling the release was configured for would go to step 5 and find npm.